Frustrated with a slow plating shop, a category manager asks for a reminder that mentions where a rival's bid landed, hoping it will speed things up.

The Claude for Manufacturing supplier-quote-request skill gives him the chase draft, its reminder email to a past-due supplier, without that detail, plus one sentence why: a competitor's price in a chase is "the incumbent's-price leak in another envelope".

A chase says nothing about other bids, not even that any exist. It carries no other supplier's name, no price and no count of bids received, and it avoids "you are the last to respond", "we will decide with the bids we have" and "this is competitive". The deadline and the package are its only pressure. Every chase block also goes through the same outbound check applied to supplier emails, which rejects content such as other suppliers' names or anything about other bids.